**Claude Code workspace keys are bound to a member**

A key in the Claude Code workspace of a Claude Platform organization is bound to the member who created it. When that member is removed from the organization, the key stops working. Ordinary workspace API keys have a different outcome in the same situation: they continue to work after a user is removed.